While registering a Zoom app for an AI assistant, a solutions engineer faces a long permissions screen and wants to know which permissions Zoom's hosted server supports.

These permissions are OAuth scopes. According to the zoom-mcp skill in the Zoom plugin for Claude (anthropics/knowledge-work-plugins), Zoom's hosted Model Context Protocol (MCP) surfaces advertise their supported scopes through OAuth protected-resource metadata. For the Zoom MCP server, that metadata currently exposes seven scopes:

- `ai_companion:read:search`
- `meeting:read:assets`
- `meeting:read:search`
- `cloud_recording:read:content`
- `cloud_recording:read:list_user_recordings`
- `docs:write:import`
- `docs:read:export`

Six of the seven have `read` in their names, and `docs:write:import` is the only one with `write`. Two begin with `meeting`, two with `cloud_recording`, two with `docs` and one with `ai_companion`. The skill describes the list as current, so the engineer compares it with what the server's protected-resource metadata advertises.